**`tool_use_id` when a Claude response requests several tools**

`tool_use_id` is the field on a `tool_result` block that ties a tool's output to the call that asked for it. If a Claude API response contains several `tool_use` blocks, your code runs them all and builds one `tool_result` for each, copying that call's own `id` into the field. The results then return together in a single user message. In this Python example, `first` and `second` are two `tool_use` blocks from one response.

```python
messages.append(
    {
        "role": "user",
        "content": [
            {"type": "tool_result", "tool_use_id": first.id, "content": json.dumps(first_result)},
            {"type": "tool_result", "tool_use_id": second.id, "content": json.dumps(second_result)},
        ],
    }
)
```